One tool, an explicit `tool_choice` setting, and tool names and descriptions phrased from the model's point of view are the three points that matter when Claude should return JSON. Advice on schema definition, error handling and testing did not replace them: Claude 3.5 Sonnet, judging the recorded evaluation in Anthropic's July 2024 Claude Cookbook retrieval augmented generation (RAG) guide, rejected an answer that focused on those topics. The guide's reference answer gives the three points as the setup for producing JSON output through tool use.